**Could my developers lose anything when HIPAA gets switched on for Claude Code? Some of them have old sessions they still look at.**

Yes, and permanently. After the HIPAA configuration (unified or earlier) is applied to your Claude organization, developers' computers can delete local work that has been idle for 30 days. If you or the developer set a cleanup period, that period is used instead.

The deletion covers Code tab sessions in Claude Desktop, Cowork (local mode) tasks, and Claude Code transcripts and prompt history. It can begin within minutes of the app next opening, which leaves little time to react afterwards. Ask developers to back up their local work before you deploy managed settings to their computers.